Samir builds a support-desk agent and logs each session's startup. One morning the log shows his ticketing connection as neither ready nor failed when the first turn begins, and he starts drafting code to restart the whole session whenever that happens.

A restart is not needed. In the Claude Agent SDK, Model Context Protocol (MCP) servers, the components that give an agent external tools, start connecting when the session starts. The first turn waits for some of them so that Claude can use their tools right away, and how long it waits depends on the kind of server and where it was configured.

A server that is still connecting when the first turn starts shows a `pending` status in the init message, which reports each server's status at the moment it is sent. That server keeps connecting in the background, and Claude can use its tools once it connects.